Rhizome AI, a plugin in the Claude Marketplace, says its datasets include international standards and US market access data. Under international standards, the listing names ICH, IMDRF, PIC/S, ISO and GHWP. Under US market access, it names three kinds of data: CMS coverage decisions, HCPCS codes and Part B drug pricing.